**Q: Some rows from the Claude Enterprise effective spend limits endpoint show `"0"` and others show `null`. Both mean "no limit," don't they?**

Only `null` does. In rows returned by `GET /v1/organizations/spend_limits/effective`, the two values of `amount` mean very different things:

- `null`: the member's cap is unlimited.
- `"0"`: the member has included usage only.

The difference matters when you scan the Spend Limits API for members who are close to their cap. Count anyone with a `"0"` cap as already at the limit, and compute `period_to_date_spend / amount` only for members whose cap is a positive number. An unlimited member has no cap to divide by.